**Does "user data" access include removal?**

*Our Compliance Access Key was issued with `read:compliance_user_data`. My understanding is that this one scope covers everything about user content, deleting included. True?*

It covers retrieval only. Removing content through the Compliance API takes a second scope, `delete:compliance_user_data`, which is granted separately when the Compliance Access Key is created in claude.ai. Delete chat, Delete file, Delete project document, and Delete project all require it, and each of them deletes permanently, with no recovery window. These endpoints are available only to Claude Enterprise organizations. An Admin API key (`sk-ant-admin01-...`) is not a substitute: both scopes exist only on Compliance Access Keys (`sk-ant-api01-...`), and Admin API key calls return 403 Forbidden.